A woman who sells handmade ceramics has both her storefront and her payment processor connected. She worries that each mug she sells will show up twice in her growth numbers, once as an order and once as a payment.

The growth-pulse skill in Anthropic's Small Business plugin warns against double-counting across sources. Its example matches her setup: a Shopify order settled in Stripe is one sale. The instruction to Claude is to pick one revenue source and name it. Because the skill pulls from several tools at once, including Shopify, PayPal, Stripe, Square and QuickBooks, the same sale can appear in more than one of them. Her report therefore takes revenue from a single source and states which one it used.